**How to turn on async tools in Claude Managed Agents on Claude Platform on AWS**

By default, a Managed Agents agent can't reply or do other work until a tool call ends. Async tools remove that wait: the agent writes short scripts that call its tools, and the conversation continues while the calls run. These steps cover the setup on Claude Platform on AWS, where the feature is in beta, as it also is on the Claude API and on Claude Models on Google Cloud (Anthropic managed).

1. **Pick a model from the AWS list.** Eleven models qualify: Claude Fable 5.2, Fable 5.1, Fable 5, Opus 5.6, Opus 5.5, Opus 5, Opus 4.8, Sonnet 5.6, Sonnet 5.5, Sonnet 5, and Haiku 5.5.

2. **Send the beta header.** A beta header opens access to experimental features and new model capabilities before they join the standard API. Async tools need this value, and no other beta header is listed as required:

```
managed-agents-2026-04-01
```

3. **Enable the feature when you create the session.** The setting applies to that one session. Include this field in the creation request (the other fields are omitted here):

```json
{
  "async_tools": {"type": "enabled"}
}
```

4. **Prepare the client.** Your application has to answer each tool call that waits on it, for a confirmation or a result, when that call's event arrives. An existing client might need an update to do this.

If all of the agent's tool calls are short, a session without async tools is simpler, and you can leave the setting out.